Picsart Media Studio is a video and image plugin in the Claude marketplace on claude.com. Among the tools named on its listing are these eight:

```
picsart_media_import_figma_paint
picsart_media_import_svg_path
picsart_media_discover_fonts
picsart_media_list_fonts
picsart_media_expand_scene_ref
picsart_media_get_capabilities
picsart_media_get_recipe
picsart_media_get_scene_schema
```

Two of the names begin with "import" after the `picsart_media_` prefix, two end in "fonts," three use "get," and one uses "expand."